A localization platform translates whole manuals in the background. When a translation completes, Claude may just have asked for a glossary lookup, or it may have finished talking altogether. The developer wants one rule for where the finished text belongs.

For async tools on the Claude API, on models that support them, the placement of a late result (a `tool_result` sent after the call's initial running result) follows from Claude's most recent response:

* If that response contained tool calls, such as the glossary lookup, the late result travels in the `user` message that answers those calls.
* If it ended the turn, a `user` message consisting only of the late result is fine, unless the response was empty, meaning its `content` had no blocks.
* If it contained a server tool call or MCP connector call that has no result yet, neither rule settles the matter. That case has separate handling.